When a user of Adspirer Search Ads, Adspirer's Claude plugin, wants to study rivals, they supply domains and get research on public competitor ads and messaging; the skill responsible is `adspirer-search-competitors`. Turning research into a new Google Ads or Microsoft Advertising campaign is a separate job: the campaign is planned, approved by the user and created paused, and that work belongs to `adspirer-search-campaigns`.